`/v1/environments` is the base path for environments, the reusable container templates of Claude Managed Agents (beta). A `POST` to it creates an environment. A `GET` lists environments, with pagination controlled by `limit` and `page`. Appending an ID and sending `GET` retrieves one environment.

```
POST /v1/environments
GET  /v1/environments
GET  /v1/environments/{id}
```